A study coordinator must tell the clinic's blood-draw staff which tests a new trial needs and whether participants should skip breakfast. In a protocol drafted with Anthropic's clinical-trial-protocol skill from the life-sciences repository, Section 8.2 answers this. The skill specifies a complete blood count (CBC) with differential, for which fasting is not required. It also specifies a comprehensive metabolic panel, with creatinine clearance calculated by the Cockcroft-Gault equation; for this panel the protocol states whether fasting is required for glucose. Coagulation tests (PT/INR and aPTT) and urinalysis appear only if relevant. Disease-specific labs, such as thyroid function, cardiac biomarkers or tumor markers, are listed alongside these. Reference ranges are the local lab's normal ranges, and timing follows the protocol's Schedule of Activities.